A response that contains only text and no tool call, arriving while a slow job is unfinished, can look like Claude has dropped the task. On the Claude Messages API it means that Claude had something to say to the user and ended its turn. The application lets the job complete and then sends the outcome in a new `user` message. This is expected behavior for async tools, where a call first answered with `status: "running"` gets its result later.